A warehouse operations assistant has a large catalog of tools, most marked to load only when needed. Engineers reword the descriptions of rarely used tools every week, and they ask whether these edits break conversations already in progress with Claude Opus 5.5 on the Claude API.

It depends on whether the tool has come into play. Claude Opus 5.5 has preserved thinking, so thinking blocks sent back to it get a prefix check, which fails when `system`, `tools`, or an earlier message changed after a block was produced. A tool with `defer_loading: true` that nothing has referred to is excluded from what counts as a change. Such a tool isn't in Claude's context until something refers to it. The exemption covers only unreferenced deferred tools. For other tools, a change as small as one word of a description can fail the check.